Every evening Amara, who sells software to small businesses, stays late clearing the same repetitive chores. She has never programmed and doesn't know where a person like her would begin automating any of it.

Jared Sires, who built tools for Anthropic's sales team, gave advice for sellers wondering whether they could build something similar. In Anthropic's June 5, 2026 article, it came to three steps: open Claude Code, find one task that's slowing them down, and ask Claude how to build a solution for it.

His own history fits the advice. Sires had never written a line of code before joining Anthropic in 2024, and he was answering customer emails until 9 or 10 p.m. With Claude Code he created CLAFTS, short for Claude Drafts, which drafts email replies inside Gmail.